For a radio station's morning trivia segment, a Go program asks Claude Opus 5.6 to write questions. The host's screen should show only the finished question, while the producer's screen may also show the reasoning behind it. The developer needs a clean way to split the two.

The response already separates them. When thinking (Claude's internal reasoning) is active, `Content` in an Anthropic Go SDK response holds one or more `anthropic.ThinkingBlock` items before the final `anthropic.TextBlock`. A type switch on `block.AsAny()` sorts them:

```go
for _, block := range resp.Content {
    switch b := block.AsAny().(type) {
    case anthropic.ThinkingBlock:
        fmt.Println("[thinking]", b.Thinking)
    case anthropic.TextBlock:
        fmt.Println(b.Text)
    }
}
```

`b.Thinking` goes to the producer and `b.Text` to the host. On Claude Opus 5.6, `b.Thinking` is empty unless the request sets `Display` to `anthropic.ThinkingConfigAdaptiveDisplaySummarized` in `ThinkingConfigAdaptiveParam`.